**Accounting operations by AI over MCP**

If an operation can be done in the application, it can be done by AI: this is the promise attached to one accounting plugin in the Claude marketplace. The listing says users can carry out any accounting operation via MCP (Model Context Protocol), so the application's own abilities set the scope of what AI can do. The plugin making this claim in its listing is stub, described there as "Super simple AI native accounting".